**Q: In the backlog that /sprint-planning produces, P1 is the stretch tier, isn't it?**

Not quite: P2 is the stretch tier. The sprint backlog template in the `/sprint-planning` skill, from Anthropic's product-management plugin in anthropics/knowledge-work-plugins, ranks items in three priorities. P0 is "must ship", P1 is "should ship" and P2 is "stretch". Every item also lists an estimate in points, an owner and its dependencies:

```markdown
| Priority | Item | Estimate | Owner | Dependencies |
|---|---|---|---|---|
| P0 | [Must ship] | [X] pts | [Person] | [None / Blocked by X] |
| P1 | [Should ship] | [X] pts | [Person] | [None] |
| P2 | [Stretch] | [X] pts | [Person] | [None] |
```